**Q: If I delete the organization plugins endpoint from our Claude Desktop config, do the plugins stay on people's laptops?**

No, they are removed. Claude Desktop v1.32885.1 (2026-08-18) changed organization plugin delivery for third-party (3P) deployments: when the organization plugins endpoint was removed from the configuration, the plugins that it had installed were removed from members' devices. This brought the endpoint in line with plugin marketplaces, where removing a marketplace already removed its plugins from devices. Before you take the endpoint out, check whether members still depend on anything that it installed, because deleting the setting takes those plugins away too.